A first-shift supervisor arrives early every day to stitch yesterday's numbers together before the production meeting. Anthropic's Claude for Manufacturing plugin includes `daily-production-report`, which builds what its README says a supervisor otherwise spends 60 to 90 minutes assembling by hand. Asking "how did we do yesterday?" or "morning report" produces output against plan; OEE (overall equipment effectiveness) with its three components shown separately; the downtime log ranked both by minutes lost and by how often things stopped; scrap and downtime in dollars rather than counts; what moved since last week; and the exceptions that need a decision today. For each exception the skill drafts one specific schedule move and traces what that move displaces, so he can see which other work is affected before he agrees to it.